A radio station's producer tool streams Claude's interview notes and stores a speed tag with each transcript. Its developer assumed the tag described whichever model finished the notes, but it never changes when a backup model steps in partway through.

The Claude API reports the speed that ran in `usage.speed`, and reading that field is how you learn whether a response was served in fast mode (requested with `speed: "fast"`) or at standard speed. Streaming is the exception. In a stream, `usage.speed` keeps the value from the first event. If the first model refuses later and a fallback model takes over, no field shows the fallback model's speed.

The producer tool should therefore treat the tag on a streamed transcript as the speed at the start of the stream, and mark the fallback portion's speed as unknown.